The **Promotional credits** section of the Billing page in the Claude Console shows the API credits included with a Claude Max, Ultra, or Team plan. It lists the amount of the credits and their expiry date for the organization linked to the plan. The page is at `platform.claude.com/spending/billing`.